Letting a backend service call Claude Models on Google Cloud (Anthropic managed) takes a project-level role grant for the service account it runs as. The role to grant for calling the API is `roles/claude.user`, and the member value carries the `serviceAccount:` prefix. The gcloud CLI command that makes the grant is `gcloud projects add-iam-policy-binding`:

```bash
gcloud projects add-iam-policy-binding my-project-id \
  --member="serviceAccount:my-app@my-project-id.iam.gserviceaccount.com" \
  --role="roles/claude.user"
```